**At work, Claude Code answered my report with "Couldn't send feedback: Feedback has not been enabled for your organization." Now `/feedback` says it's disabled by policy. Did I break something?**

You didn't. When the colon in `Couldn't send feedback` is followed by a sentence about your organization, the organization is refusing feedback. Another wording of such a refusal is `Feedback collection is not available for organizations with custom data retention policies.`

Following a refusal, `/feedback` can reply for seven days that your organization's policy has disabled it, which matches what you're seeing. The refusal message for your case points to github.com/anthropics/claude-code/issues for reporting a bug. Issues there are public, so keep anything confidential out.